How much quality does a 71% cost cut give away? Measured against Claude Fable 5.2 alone at `high` effort on Anthropic's internal defect-search benchmark, it gave away 7.5 points of mean F1. Against the solo `medium` run, a 56% saving cost 4.3 points, and against solo `low`, a 54% saving cost 3.2 points. All three comparisons describe one configuration on Claude Managed Agents, priced at $165 USD per run: Claude Fable 5.2, tested before release, orchestrating at `high` and passing each corpus part to a Claude Sonnet 5.5 subagent.